Two plugins at an architecture practice both show the same company-wide access level, and a developer needs to know which was set deliberately and which merely follows its collection.

The Claude Enterprise Plugins API reports this on the plugin object. `organization_installation_preference` holds the organization-wide installation value of an organization-owned plugin, resolved in order: the plugin's own organization-wide setting if it has one, otherwise the default of its marketplace (the container it lives in), otherwise `not_available`, which hides it. While the value comes from the marketplace default, `organization_installation_preference_inherited` is `true`.

Setting an organization-wide value on a plugin stops it from inheriting the default. To make it follow the marketplace again, the developer removes that organization-wide setting with `DELETE /v1/organizations/plugins/{plugin_id}/installation_settings/{target}`, using an Enterprise Admin API key; `write:plugins` is accepted.